# Worked example: a calendar agent with the Python tool runner

The tool runner in the Anthropic Python SDK, found under the beta messages namespace, executes Claude's tool requests in a loop until Claude is finished. This program gives `claude-opus-5-6` two calendar tools.

```python
import json

import anthropic
from anthropic import beta_tool

client = anthropic.Anthropic()


@beta_tool
def create_calendar_event(
    title: str,
    start: str,
    end: str,
    attendees: list[str] | None = None,
    recurrence: dict | None = None,
) -> str:
    """Create a calendar event with attendees and optional recurrence.

    Args:
        title: Event title.
        start: Start time in ISO 8601 format.
        end: End time in ISO 8601 format.
        attendees: Email addresses to invite.
        recurrence: Dict with 'frequency' (daily, weekly, monthly) and 'count'.
    """
    if attendees and len(attendees) > 10:
        raise ValueError("Too many attendees (max 10)")
    return json.dumps({"event_id": "evt_123", "status": "created", "title": title})


@beta_tool
def list_calendar_events(date: str) -> str:
    """List all calendar events on a given date.

    Args:
        date: Date in YYYY-MM-DD format.
    """
    return json.dumps(
        {"events": [{"title": "Existing meeting", "start": "14:00", "end": "15:00"}]}
    )


final_message = client.beta.messages.tool_runner(
    model="claude-opus-5-6",
    max_tokens=1024,
    tools=[create_calendar_event, list_calendar_events],
    messages=[
        {
            "role": "user",
            "content": "Check what I have on Monday, March 30, 2026, then schedule a one-hour planning session that day that avoids any conflicts.",
        }
    ],
).until_done()

for block in final_message.content:
    if block.type == "text":
        print(block.text)
```

**The decorator.** `@beta_tool` makes a plain function runnable as a tool and derives its input schema from the signature. No `input_schema` JSON appears anywhere.

**The function style.** Parameters carry type hints, and optional ones such as `attendees` and `recurrence` default to `None`. The docstring opens with a summary line, followed by an `Args:` entry for each parameter. Both functions return `str`, produced with `json.dumps`.

**The call.** `tools` receives the decorated functions directly. `.until_done()` runs the loop to its end and hands back the final message, whose `text` blocks hold the answer.

**The exception.** `create_calendar_event` raises `ValueError` with no surrounding `try`/`except`, because the runner wraps errors itself, just as it formats results and maintains the conversation.

The printed reply reports an existing 2pm to 3pm meeting and a planning session booked from 10am to 11am.